Permission failures in a Claude Code install have two different targets. When the install directory's permissions need fixing, the message during install is `EACCES: permission denied`. When the shell config file has to be made writable, zsh reports `zsh: permission denied: /Users/you/.zshrc` and bash reports `bash: /home/you/.bashrc: Permission denied`. The wording of the error tells you which of the two to correct.